**Exercise: Complete the Upload, Then Predict the Outcome**

This exercise uses the Claude Files API through Anthropic's Java SDK (2.56.0 or later, out of beta, no beta header). `client` is the SDK client.

**Part A.** A class uses `FileMetadata`, `FileUploadParams` and `DocumentBlockParam`. Write the three SDK imports.

**Part B.** Upload `/path/to/syllabus.pdf` from disk and print the identifier of the uploaded file.

**Part C.** A different file was uploaded with a one-hour expiry. Two hours later, a message includes a document block that references it. What happens?

**Solution A.** The three classes come from two packages. The upload request and the returned metadata live in `com.anthropic.models.files`. `DocumentBlockParam`, the block that references a document from a message, lives in `com.anthropic.models.messages`.

```java
import com.anthropic.models.files.FileMetadata;
import com.anthropic.models.files.FileUploadParams;
import com.anthropic.models.messages.DocumentBlockParam;
```

**Solution B.** Add the import for `Paths`, build a `FileUploadParams`, and hand it to `client.files().upload(...)`. The return value is a `FileMetadata`, and `id()` names the file.

```java
import java.nio.file.Paths;

FileMetadata syllabus = client.files().upload(
    FileUploadParams.builder()
        .file(Paths.get("/path/to/syllabus.pdf"))
        .build());
System.out.println(syllabus.id());
```

This upload sets no expiry, so `syllabus.expiresAt()` would be an empty `Optional`.

**Solution C.** The message fails, because it references an expired file. That failure shouldn't be read as proof of deletion: expiry isn't a guaranteed-deletion control, and File expiration in Anthropic's Files documentation is the place to check before relying on it for data handling.